# 400, 403 and 404 compared in the beta Environments API

Errors from the Claude platform's beta Environments API come with an HTTP status and an `error_code`. Four of the codes show how the statuses differ in meaning.

| `error_code` | Status | Cause |
|---|---|---|
| `invalid_metadata` | 400 | `metadata` has too many keys, an overlong key or value, or a reserved key |
| `environment_create_disabled` | 403 | Anthropic has turned off creating environments for the organization |
| `environment_update_disabled` | 403 | Anthropic has turned off updating environments for the organization |
| `environment_not_found` | 404 | `settings.environment_id` names no Environment within the organization's reach |

With `invalid_metadata`, the fault is in the content of `metadata`, and the message spells out every problem that was found.

The two 403 codes reflect a decision by Anthropic that applies to the organization. One concerns creation and the other concerns updates. Neither stops what is already there: existing environments continue to work as they are.

The 404 code is about a reference. The ID given in `settings.environment_id` does not match any Environment that the organization can reach.

Whatever the status, each error includes a `details` object of a dedicated type, and the object states the `error_code` a second time. For the four codes above, the types are `BetaInvalidMetadataErrorDetails`, `BetaEnvironmentCreateDisabledErrorDetails`, `BetaEnvironmentUpdateDisabledErrorDetails` and `BetaEnvironmentNotFoundErrorDetails`.